Diego, a contractor hired for backend work, wants Claude to ignore the frontend package's instructions. The full-time staff need those instructions, so he can't commit a change that affects them.

In Claude Code, the `claudeMdExcludes` setting skips matching `CLAUDE.md` files, and exclusions meant for one person go in `.claude/settings.local.json`. Diego creates that file:

```json
{
  "claudeMdExcludes": [
    "**/packages/web/**"
  ]
}
```

One step is easy to miss. Claude Code adds `.claude/settings.local.json` to your global gitignore when Claude Code itself saves a setting there. Diego wrote the file by hand, so he should add it to his gitignore himself. With that done, the exclusion stays on his machine and his teammates' sessions keep loading the frontend instructions.